**Design note: a "last changed" report for Claude Code managed settings**

*Goal.* An internal page lists the RBAC Groups of our Claude Enterprise organization and shows when each group's Claude Code managed settings changed.

*Data access.* For each group ID we call `GET /v1/organizations/claude_code/managed_settings/rbac_groups/{rbac_group_id}` on the Claude API. The call retrieves one group at a time. It belongs to the Claude Code Managed Settings API, which is in beta and open only to Claude Enterprise organizations.

*Decision 1: `updated_at` is labeled "settings or position changed".* The field is an RFC 3339 time that covers two events, a change to the group's settings and a change to its place in the order. Whenever the number of groups in front of a group goes up or down, that group's position changes too. A newer `updated_at` therefore does not prove that someone edited the settings. To detect edits, the report compares the `settings` value with the copy from the previous run.

*Decision 2: `created_at` is labeled "document first stored".* Calling it "assigned on" would be wrong. This RFC 3339 time refers to the first storage of the settings document that the group uses, which can predate the moment the group got its settings. The report also re-reads the field on every run and never caches it as a constant, because giving the group a different document changes the value.

*Decision 3: deleted groups get a separate marker.* Deleting an RBAC Group does not remove its settings from `rbac_group_order`. They stay there while matching no member. When `rbac_group_status` has the `type` value `deleted`, the row is flagged so that nobody takes those settings to be in effect for anyone.